`"previous_message_id": null` is the first-turn setting for cache diagnostics, the Claude API feature that finds where consecutive prompts diverged. Sent inside the `diagnostics` object, it opts the request in although no prior message exists to compare against. The Anthropic Python SDK spells the null as `None`:

```python
import anthropic

client = anthropic.Anthropic()

r1 = client.beta.messages.create(
    model="claude-opus-5-6",
    max_tokens=1024,
    cache_control={"type": "ephemeral"},
    system="You are an AI assistant analyzing a large document. <document>...</document>",
    messages=[{"role": "user", "content": "Summarize section 1."}],
    diagnostics={"previous_message_id": None},
)
```

A fingerprint of this request is stored, and the second turn can reference it through `r1.id`.